**My agent paused, came back, and its next turn got a 404 with `thread_not_found`. What now?**

That 404 means the Claude API can't continue the message thread your request pointed at. A message thread (beta, header `message-threads-2026-08-12`) is a conversation the Messages API stores for a short time, which a continue request extends by naming `previous_message_id`.

Recover by replaying. Send the whole conversation, including the new messages you were trying to add, as a fresh create request with `system` and `tools` included and this `thread` value:

```json
{"type": "create"}
```

The API stores the conversation under the new response `id`, and later turns continue from there. Keep your own copy of the conversation so that a replay is always possible. The failed request used no tokens.